**Worked example: a 3 November request in the quote-build skill**

The file `date-and-load.md`, part of the quote-build skill in the Claude for Manufacturing plugin, includes a sample report for a date that cannot be met. It begins:

> "The requested 3 November is not achievable. Cell B is loaded to 92% through late October on committed work, and the 6061-T6 is on a four-week lead time against an order that has not been placed. The earliest defensible date is 21 November, assuming material is ordered this week."

The report adds that if 3 November is firm, the conversation is about what gets displaced, which is worth flagging to scheduling before the quote goes out.

The sample follows the skill's rule for a failed date: state that it cannot be met, then give the earliest date that can. The skill's reasoning is that a realistic alternative lets the estimator hold a commercial conversation, while a silently promised impossible date is the failure the step exists to prevent.

Material is one of the two obstacles cited, which fits the skill's observation that material lead time frequently dominates. Its separate illustration is that four-week steel makes a three-week delivery impossible regardless of machine activity.

Behind such a report sits the job's work content, meaning setup plus run hours by work centre. Those hours come from each operation's winning rung on the hours ladder in `hours-ladder.md`, with the basis named, as in "Cell B: 31.4 h, rung 2, closed-job actuals". A check built on first-principles hours has to declare that. Claude also names what it did and did not examine, for example noting when machine hours were visible and labour availability was not, so the estimator has a caveat to weigh.